A gym-management dashboard pastes thousands of attendance rows into the prompt so Claude can look for trends. A better route on Claude Platform is to give the file to the code execution tool, which runs code in a sandboxed container.

There are three steps. Upload the file through the Files API, reference its ID in a `container_upload` content block in the user message, and include the tool in the request. In the Python SDK:

```python
client = anthropic.Anthropic()

file_object = client.files.upload(file=Path("data.csv"))

response = client.messages.create(
    model="claude-opus-5-6",
    max_tokens=4096,
    messages=[{
        "role": "user",
        "content": [
            {"type": "text", "text": "Analyze this CSV data"},
            {"type": "container_upload", "file_id": file_object.id},
        ],
    }],
    tools=[{"type": "code_execution_20250825", "name": "code_execution"}],
)
```

The text block carries the instruction, and the `container_upload` block next to it points at the uploaded attendance file.